**Which beta flag unlocks putting a system message in the middle of a chat with Claude Opus 4.8?**

None was needed. Mid-conversation system messages launched on May 28, 2026 with no beta header. On Claude Opus 4.8, a Messages API request could carry an entry with `role: "system"` in the `messages` array after a user turn:

```json
{
  "model": "claude-opus-4-8",
  "messages": [
    {"role": "user", "content": "Draft the next chapter outline."},
    {"role": "system", "content": "Keep each outline item to one line."}
  ]
}
```

The fragment shows only the relevant fields. Such messages were subject to placement rules, so check those rules before inserting one at an arbitrary position. The feature preserved prompt cache hits when instructions changed during a long-running session.